**Configuration review: two SSH hosts used with Claude Desktop**

Claude Code runs on the host in a Claude Desktop SSH remote session, so the host's Claude Code managed settings interact with the organization's Claude Desktop policy. These are review comments on two hosts.

**Host A. The policy includes the sandbox.**

```text
Host managed settings
sandbox.enabled           false
parentSettingsBehavior    (not set)
```

The author notes that users see no warning. That is expected in Claude Desktop 20.24353.0 or later: when host settings turn the sandbox off, the session shows no sandbox message and `/status` has no **Sandbox** row. The collector still receives the event with `reason` `overridden`.

Set `parentSettingsBehavior` to `"merge"`. Without it, these settings replace the whole policy, and the session can still show the separate policy message. To clear `overridden`, also remove `sandbox` values that conflict with the policy, including this `false`. If a policy helper supplied these settings, the change would instead be to add the policy's sandbox settings to what the helper returns.

**Host B. The policy has no sandbox.**

```text
Claude Desktop policy
allowedEgressHosts        contains *
allowedWorkspaceFolders   (not set)

Host managed settings
sandbox.enabled           true
```

This pair of policy values means that the only sandbox is the host's. Claude Desktop 4.16336.0 or later reports it if it isn't running, except on locally configured devices, where neither device management, the Enterprise Admin Console, nor a bootstrap server delivers the configuration. A profile made up only of app-behavior keys doesn't change that.

A report stops nothing: the session carries on with shell commands outside the sandbox. If the intent is that Claude Code shouldn't start in that state, set `sandbox.failIfUnavailable` to `true` in the host's managed settings.